**If I skip `event_start` and `event_delta` in my Claude Managed Agents handler, do I lose any content?**

No content is lost. Those two types are preview events from event deltas, a beta feature that shows an agent's text while the model is still generating it. They are a best-effort display aid layered on top of the normal session event stream. The buffered events, including the `agent.message` that holds the finished reply, still arrive as usual, so a client that ignores previews receives a complete and correct stream. What you give up is the incremental rendering: the text becomes visible only once each model request completes. Previews are also opt-in per connection, so a stream opened without the `event_deltas[]` query parameter doesn't request them at all.